**Q: When I fetch a Claude Tag Slack channel, some of the settings are null. How do I see what's really in effect there?**

Pass `include_inherited=true`. By default, the Get Slack Channel endpoint of the Claude API beta, GET `/v1/organizations/claude_tag/slack_channels/{id}`, returns in `settings` only what the channel itself stores. A null in that default response means the setting is not set on the channel and is inherited. With `include_inherited=true`, `settings` instead holds what applies in the channel once the settings levels above it are taken into account. If one of those levels could not be read, the request fails with 503 rather than resolve against it.